**Where's the Claude bash tool available, and is it beta anywhere?**

The bash tool, which lets Claude request shell commands for your application to run, is stable on each of these platforms:

- Claude API
- Amazon Bedrock
- Amazon Bedrock (bedrock-runtime)
- Claude Platform on AWS
- Claude Models on Google Cloud (Anthropic managed)
- Claude Models on Google Cloud (Google managed)
- Microsoft Foundry

None of those seven carries it as a beta. The current version is `bash_20250124`, which requires no beta header. It is a client tool, so your application runs the requested commands in a bash session it owns, whichever of these platforms serves the Claude model.